**`claude_security_knowledge_document_created`**

The activity type `claude_security_knowledge_document_created` (object `ClaudeSecurityKnowledgeDocumentCreated`) is returned by the Claude Compliance API endpoint `GET /v1/compliance/activities`. It records that a knowledge document was created in a Claude Security scan project. Besides `actor`, it carries `memory_id` for the new document, `scan_project_id` for the project that holds it, and `workspace_id` for the workspace that the scan project belongs to. An excerpt, with `actor` and most optional fields omitted:

```json
{
  "type": "claude_security_knowledge_document_created",
  "memory_id": "mem_...",
  "scan_project_id": "spj_...",
  "workspace_id": "wrkspc_..."
}
```